**We push Claude Code policy from more than one admin source. What format does `allowedMcpConfigFlagServers` take, and can I drop it into whichever source is easiest?**

The format is an array of strings, where each string is the exact name of an MCP server, for example `["xcode-tools"]`. The key is unset by default and has Managed scope, so it goes in the settings your organization deploys.

Placement matters. Put the same list in every admin source that sets `disableSideloadFlags`. Don't add it to a source that lacks `disableSideloadFlags`, because Claude Code might then ignore the rest of your policy. The list lets an app such as Xcode pass MCP servers through `--mcp-config` while `disableSideloadFlags` is on, and it requires Claude Code v2.1.359 or later.